**OAuth on each MCP server behind a tunnel**

OAuth on a tunneled Model Context Protocol (MCP) server is something your organization configures, server by server. An MCP tunnel on Claude Platform (research preview) brings encrypted traffic to the upstream server but never authenticates to it. When the server wants an OAuth or bearer token, provide it the way you would for any MCP server, separately from the tunnel. In the MCP connector of the Messages API, the option for this is `authorization_token`.